Client tools on Claude Platform are built-in tools that run where the developer's code runs. Memory and bash are two examples. They have the same shape as a custom tool, with one difference: Anthropic publishes their schemas and trains Claude on them, so the developer doesn't define the schema. Execution stays with the developer. This sets them apart from server tools such as web search, which Anthropic executes on its own infrastructure.